For a year, the developer of an appliance-repair helpdesk has copied text out of manufacturer manuals by hand and pasted it into prompts for Claude. The manuals are all PDF files, and new ones keep arriving. He wonders whether the copying step is needed at all.

Claude Platform supports PDF input, a feature named PDF Support, so a manual is a kind of input that the Claude API handles. The support has limits, and his longest manuals need to be compared against them before he retires the old routine.

The handling capabilities, the limits and examples are published on one page, which returns Markdown when fetched:

```bash
curl https://platform.claude.com/docs/en/build-with-claude/pdf-support.md
```

He uses the examples on that page as the model for his first request.